**Q: How does the TRES contacts export deal with the same EVM address showing up with different capitalization?**

It treats the variants as one address. EVM addresses can appear in different checksummed forms, meaning different mixes of upper- and lowercase letters. The `tres-export-3rd-party-contacts` skill in the TRES Finance plugin for Claude Code therefore always compares addresses in lowercase when deduplicating, using a dictionary keyed by:

```python
accountIdentifier.lower()
```

Here `accountIdentifier` is the address field returned by the TRES query. Lowercasing applies only to the comparison. The exported workbook preserves the original case, keeping the casing of the first occurrence.